**Q: We already have a web editor. Must we rebuild it from scratch to get it into Claude?**

Not necessarily. An MCP App (interactive UI that your MCP server renders inside Claude) supports embedded websites: it loads your own site in an `<iframe>` within the app. A product's editor or dashboard is the kind of thing this is for.

Whether it works depends on how your connector is set up. The connector has to be backed by a remote server. For a directory connector, embedding is available only under a Verified listing, and Community-listing installs don't get it. For a custom connector, embedded websites aren't available in every organization, so check your organization's access before committing to this approach.